**Self-check exercises: MCP tunnels setup commands**

Four scenarios follow for the `setup` binary used by MCP tunnels on Claude Platform (research preview). `setup init` provisions a tunnel, and `setup renew-cert` replaces the proxy's server certificate.

**1. An engineer runs `setup init` with no `--api-url` flag. Is the invocation necessarily incomplete?**
Not necessarily. The Claude API base URL is required, but the command also reads it from the `API_URL` environment variable. The input is missing only when both are absent.

**2. The environment for `setup init` sets `ANTHROPIC_FEDERATION_RULE_ID`, `ANTHROPIC_ORGANIZATION_ID`, `ANTHROPIC_IDENTITY_TOKEN` and `ANTHROPIC_IDENTITY_TOKEN_FILE`. It has no `ANTHROPIC_WORKSPACE_ID`. What needs fixing?**
One of the two token variables has to go. `setup init` authenticates through Workload Identity Federation and takes exactly one of `ANTHROPIC_IDENTITY_TOKEN_FILE` or `ANTHROPIC_IDENTITY_TOKEN`. The missing workspace ID is fine, since that variable is optional.

**3. A server certificate has 80 days left. What does this command do?**

```bash
docker compose run --rm setup renew-cert --output dir:/data
```

It renews the certificate. Without `--renew-before`, the default of `0` applies, and the command always renews.

**4. A nightly job should leave the certificate alone until about its last month. Which change achieves that?**

```bash
docker compose run --rm setup renew-cert --output dir:/data --renew-before=720h
```

`--renew-before` skips renewal whenever the existing certificate has more than the stated duration remaining. At `720h`, the command is a no-op while more than 30 days of validity remain, so running it on a fixed nightly schedule is safe.